**Two entries for the same employee overlap on my timesheet. The payroll-prep skill just combines them into one shift, correct?**

No. The payroll-prep skill in Anthropic's Small Business plugin tells Claude never to merge one person's overlapping entries automatically. The wording in its timesheet intake reference is: "Overlapping entries for one person are never merged automatically — they are flagged."

Suppose an employee has one entry from 8 AM to 1 PM and another from noon to 4 PM on the same date. The skill's instruction is to flag the pair, not to collapse it into a single 8-to-4 shift. This rule applies during normalizing, the step that turns timesheet hours into one row per person per day.